A platform team manager worries that if her engineers hit a bug in a new AI tool, they will have nowhere to report it and will lose confidence. She asks what vendor support looked like for another adopter.

Austin Ray, Senior Software Engineer at Ramp, addressed this in Anthropic's customer story about Ramp's use of Claude Code. "Our partnership with the Anthropic team has been exceptional," Ray said. He explained that Ramp had direct communication channels where its engineers could flag issues as they arose, and that the response had consistently been swift and effective. According to Ray, this support built tremendous trust in both Claude Code and the relationship with Anthropic, which made it easier for Ramp to confidently expand its use of the tool. The story credits this relationship with further accelerating adoption at Ramp.